How much execution falls on the developer in Claude Managed Agents? It happens in two cases. The developer's application handles calls and returns results for custom tools, and the developer's worker runs the file and bash tools of `agent_toolset_20260401` when the environment is `self_hosted`. Everything else is on Anthropic's side: its orchestration layer takes care of MCP tools declared with `mcp_toolset`, and Anthropic runs the prebuilt Claude Agent tools outside that one exception.